`client.messages.stream()` in the `anthropic` Python SDK 1.x streams structured output when given a type, such as a Pydantic model, as `output_format`. Inside the `with` block, `get_final_message()` returns the completed message. Check its `stop_reason` next: any value other than `"end_turn"` is treated as no structured output and raises an error. The parsed object is then read from `parsed_output`.

```python
with client.messages.stream(..., output_format=Order) as stream:
    message = stream.get_final_message()
if message.stop_reason != "end_turn":
    raise RuntimeError(f"No structured output: {message.stop_reason}")
order = message.parsed_output
```